**Q: The final reply looks fine, but how do I verify that my plugin sent the right arguments to the MCP server?**

`claude plugin eval` in Claude Code gives you two ways. The strict one is an `expect:` block in the mock file's frontmatter, which guards the tool input. When a call violates it, the run aborts with score 0 and records the reason.

```markdown
---
expect:
  title: string
  priority: [low, medium, high]
---

Created issue #4821: {{input.title}}
```

The other is a grader with `target: mock_calls`, which grades the mocked calls themselves. In a run that compares against the no-plugin baseline, a `regex` grader with that target is normally reported as an unscored pass/fail indicator when every mocked server in the case is one your plugin declares.